Once a month, a developer at a public-library catalog vendor compares live Claude Platform settings against the Terraform files by eye, hoping to spot edits that colleagues made by hand. She wants a nightly job to take over.

Such differences are called drift, and with the Anthropic Terraform provider (`anthropics/anthropic`) the job should run two commands on the same schedule:

```bash
terraform plan
terraform plan -refresh-only
```

The ordinary `terraform plan` catches drift. The second command matters for one case in particular: `terraform plan -refresh-only` shows a federation rule that someone enabled in another workspace.

That case has a time limit. The refresh-only plan shows the change only if no `terraform apply` has run since it was made. If a colleague enables the rule in the morning and a release applies at noon, the nightly refresh-only plan won't show it.